# Troubleshooting long-context failures in Claude Desktop on an LLM gateway

**The first message in a session fails with a `400`**

This can happen after you set `supports1m` or mark a model as supporting 1M tokens in the gateway's model list. In both setups the gateway must accept `context-1m-2025-08-07` in the `anthropic-beta` request header. If it rejects the value and replies with nothing but its own wording, for example `upstream rejected the request`, the session keeps the value and the user's first message fails. Make the gateway accept it.

**A 1M session behaves as if it had 200K tokens**

Look for a `400` whose message includes `context-1m-2025-08-07`. On that error the session repeats the request without the value and from then on assumes a 200K-token window. The fix is the same: accept the header value.

**Large requests fail and the session never recovers**

The gateway or the provider may accept fewer tokens than the window that the session assumes, so requests beyond the real limit fail. A session responds by compacting (summarizing the conversation and continuing from the summary) and retrying, but only if the provider's too-long error arrives unchanged. Check whether the gateway rewrites that error.

**The turn stops with `Prompt is too long`**

On a model ID that the session doesn't recognize, this message appears when the summary request for compaction fails. No request for Claude's reply is sent to the gateway in that case, even if the provider would have accepted it, so the logs won't show one. The related help topic is `Your context window is full`.